**A file edit through the studio's file server gets blocked**

Priya, a game developer, keeps her repository checked out on her laptop's own disk. She asks Claude to update a config file and pastes its location as `\\server\share\file`. The edit is blocked.

Her Claude Code session is running into the worktree-isolation guard, which checks that writes and command working directories don't reach the shared (main) checkout. When the session's checkout is on a local disk, the guard blocks network-shaped paths: a drive that isn't on your machine, a UNC share such as `\\server\share\file`, or a `/net` automount path. It can't verify that such a path stays out of the shared checkout.

Isolating the session in a worktree doesn't lift this block. If the file really is inside the worktree, it has to be addressed by its local, plainly-spelled path, and Claude usually retries that way.